**Q: I've used Claude Code for a while, but my CLAUDE.md stops at commands. What goes under conventions and architecture?**

The example CLAUDE.md (the context file Claude reads at session start) in Claude Academy's AI-native SDLC playbook, written for an insurer's customer portal, is a good model.

Its Conventions section names languages and frameworks: `claims-api` is Python 3.12 and FastAPI, and `portal` is TypeScript and React. It also sets rules: every endpoint needs a test in `claims-api/tests`, and dates cross the API as ISO 8601.

Its Architecture section says what each directory holds: `portal/` is the customer site, `claims-api/` its backend, and `intent/` the planning files for each change. It states that only `claims-api` talks to `claims-core`, the older internal claims system, and records that system's limit of 50 requests a second, with the instruction to cache reads and never poll.